**One apply covers encryption, access and readiness for Transcripts**

An encrypted bucket that Anthropic can reach needs several Google Cloud pieces: the bucket itself, an `HSM` Cloud KMS key to encrypt it, custom roles, and grants that give Anthropic's accounts access. In the beta of Enterprise Frontier Safeguards (EFS), customer-owned storage gets all of them from a single Terraform file, which also leaves the bucket ready for Transcripts and Safety Cases. You download that file from the Claude Console, and its name is `customer-bucket-setup-gcs.tf`.